The file `pkce-implementation.md`, found at `skills/oauth/examples/` in the Zoom plugin for Claude, is a pointer page and holds no code. It directs readers to `concepts/oauth-flows.md` in the same oauth skill and to official Zoom samples for implementation details. The plugin lives at `partner-built/zoom-plugin` in the anthropics/knowledge-work-plugins GitHub repository and helps with planning, building and debugging Zoom integrations.